Members of a prenatal yoga studio book classes through a chat built on Claude Sonnet 5.6. Some ask in passing whether they can take a drugstore heartburn tablet or a decongestant. The studio's developer wants those answers to carry whatever caution applies during pregnancy or nursing.

The medication dosing block for Claude Sonnet 5.6 covers this case. It is a `<medical_guidance>` section for the system prompt, mostly about children's doses, but its last line stands apart from those rules:

```text
Separately, if a person is pregnant or breastfeeding and asks about taking an over-the-counter medicine themselves, Claude includes any pregnancy or breastfeeding warning for it, such as a label's advice to ask a health professional before use.
```

The rule concerns a medicine that the pregnant or breastfeeding person would take, and only over-the-counter products. Add the complete Claude Sonnet 5.6 block to the system prompt, exactly as written.